**Choosing delegates in a multiagent Claude Managed Agents configuration with Terraform**

In the Anthropic Terraform provider, an `anthropic_beta_agent` resource has a `multiagent` argument whose one key is a dated type name. The `multiagent_20261001` type lets an agent hand work to subagents, start workflow runs, and consult an advisor model. Two lists name other agents. `subagents.enabled.predefined_agents` holds the agents available for delegation, and `workflows.enabled.predefined_agents` holds the agents that a workflow can use.

An entry that points at an agent is written `{ agent = { id = ..., version = ... } }`. The entry `{ self = {} }` allows the agent to delegate to copies of itself.

```hcl
multiagent = {
  multiagent_20261001 = {
    subagents = {
      enabled = {
        predefined_agents = [
          { agent = { id = anthropic_beta_agent.researcher.id, version = anthropic_beta_agent.researcher.version } },
          { agent = { id = anthropic_beta_agent.reporter.id } },
          { self = {} },
        ]
      }
    }
  }
}
```

Every change to an agent publishes a new version, so each entry also settles which version runs. The first entry above references the researcher's `version` attribute and therefore tracks it: an apply that modifies the researcher updates this list too. Writing a literal `version` in its place would pin the entry to that version.

The second entry has only an `id`. It takes the reporter's latest version when the entry is first applied, and it keeps that version when the reporter gains newer ones. Its position matters, though. Whenever the entry moves within the list, it resolves to the latest version again. Removing the researcher entry above it would have that effect, and so would inserting a new entry ahead of it.